**Which Anthropic Python SDK exceptions should a fast-to-standard fallback treat differently?**

There are three groups. On `anthropic.RateLimitError`, delete `speed` if it was `"fast"` and retry, otherwise re-raise. On `anthropic.APIConnectionError` or an `anthropic.APIStatusError` with `status_code` 500 or above, resend up to `max_attempts=3`, because `max_retries=0` disables the SDK's own retries. Other status errors below 500 are re-raised.

```python
import anthropic

client = anthropic.Anthropic()


def send_fast_or_standard(max_attempts=3, **params):
    try:
        return client.with_options(max_retries=0).messages.create(**params)
    except anthropic.RateLimitError:
        if params.get("speed") == "fast":
            del params["speed"]
            return send_fast_or_standard(**params)
        raise
    except (anthropic.APIStatusError, anthropic.APIConnectionError) as error:
        if isinstance(error, anthropic.APIStatusError) and error.status_code < 500:
            raise
        if max_attempts > 1:
            return send_fast_or_standard(max_attempts=max_attempts - 1, **params)
        raise


message = send_fast_or_standard(
    model="claude-opus-5-5",
    max_tokens=1024,
    messages=[{"role": "user", "content": "Hello"}],
    speed="fast",
)
```

Dropping from Claude fast mode to standard speed causes a prompt cache miss.